**A colleague told me Anthropic treats Opus 5.5's clearer writing as a safety matter and not only a style improvement. True?**

Your colleague is right. According to Anthropic, Claude Opus 5.5 writes more clearly than earlier models: it puts the most important information first, uses less jargon, and follows the writing rules it is given. On longer tasks it says plainly what it did, what it found, and what it needs from the user. Anthropic says these traits make Opus 5.5's work easier to check, and it counts that as a safety benefit as well as a practical one. Anthropic also says Opus 5.5 follows instructions precisely and stays in scope, so its spreadsheets, slides, and documents often need little editing.